# Should this existing agent adopt async tools? A screening guide

Async tools on the Claude Messages API suit custom tools that take minutes: you return a running result (`status: "running"`) immediately, Claude keeps working or calls the wait tool, and you send a late result when the work is done. Screen your current request settings first.

**Does the agent rely on batch processing or compaction on demand?** Neither is available. Once `messages` has a running or late result, setting the `compaction` parameter returns a 400 error, and finishing every call doesn't lift that. Plan a move to the `compact_20260112` edit, which compacts at a token threshold and isn't the same mechanism.

**Is the slow call made by a server tool, the MCP connector or programmatic tool calling?** These features are supported with limits, but their calls can't be async.

**Does it send `thread`?** That field is supported with limits of its own.

**Does it use server-side fallback?** The choice of setting changes how a mismatch shows up in any request with the wait tool, a running result or a late result. An explicit `fallbacks` list fails with a 400 error if one listed model lacks async tool support. `fallbacks: "default"` raises no such error: unsupported models are skipped, and the refusal stands when none is left for its category. Client-side fallback targets need the support too.

**Is everything else on the supported list?** That list covers prompt caching, thinking blocks in earlier responses, token counting, context editing, threshold compaction, structured outputs, mid-conversation tool changes and the advisor tool. Forced tool use is on it where the model and the thinking setting allow forcing.